After dialing Claude Opus 5.5 down to its cheapest setting, a solo developer of a photo-editing library notices that the bug reports have become thin and unreliable. The dial is effort, and Anthropic measured the same drop.

On its defect-search benchmark, run on Claude Managed Agents, Claude Opus 5.5 alone reached a mean F1 (the accuracy score) of only 0.489 at `low`, for $38 USD per run. At `medium` it reached 0.827 for $200 USD, and at `high` 0.850 for $236 USD.

If the budget is tight, a smaller model did better than `low` effort on that benchmark. Claude Haiku 5.5 alone, at its default `medium`, scored 0.577 for $25 USD, ahead on both score and price. Claude Sonnet 5.5 alone, at its default `high`, scored 0.760 for $103 USD. The developer can restore `medium` on Claude Opus 5.5 or change models.